Between requests, a fitness coaching bot tidies its conversation: it corrects typos in old messages, adds a meal-logging tool when a member upgrades, and swaps last month's chat for a summary. On Claude Fable 5.2, long sessions now end in 400 errors.

Each habit is one of the three actions that invalidate thinking blocks: editing earlier messages, rebuilding `system` or `tools`, and compacting on the client. The `thinking` blocks that come after the changed content become invalid, and a later request that sends one back to Claude Fable 5.2 fails.

With `prefix_mismatch_behavior` set to `"drop_block"` instead of the default `"error"`, the API discards the invalid block. That is a stopgap, since dropping blocks can raise output tokens. The lasting fix is an append-only history: freeze `system` and `tools` at session start, and trim context on the server.